**Claude Fable 5.2 input and output prices**

Claude Fable 5.2 is cheaper per token than Claude Fable 5.1 on both sides of a request:

| Model | Input, per million tokens | Output, per million tokens |
|---|---|---|
| Claude Fable 5.1 | $10 USD | $50 USD |
| Claude Fable 5.2 | $8 USD | $40 USD |

Migrating from `claude-fable-5-1` to `claude-fable-5-2` thus takes $2 USD off each million input tokens and $10 USD off each million output tokens.